**My `pyproject.toml` lists `anthropic` with a version range. That tells me which release my code is running against, doesn't it?**

Not quite. A manifest entry is the declared requirement, meaning what the project asks for. The installed version is whatever is present in the environment right now, and you find that out by asking Python:

```bash
python -c "import anthropic; print(anthropic.__version__)"
```

Run it in the project's own environment, since it reports the Anthropic Python SDK that the current environment has. Before a 0.x to 1.x upgrade, read both values: the requirement in the manifests and, when a project environment is available, the output of this command. A project that turns out to be on 1.x already can skip the dependency bump.